The logs at a radio station look clean: approval sent, HTTP 200 received, ad scheduled. Yet a producer had interrupted the Claude agent while the traffic manager was still reading the approval prompt, and the spot aired anyway.

The scheduler is a custom tool in Claude Managed Agents, executed by the station's own code. An interrupt can close such a call while someone is approving it, and a `user.tool_confirmation` for a closed call still returns 200. The status code therefore doesn't prove that the call is live. A client that only confirms, runs the tool and sends the `user.custom_tool_result` will execute a call that has already closed.

For a client that real users depend on, run the tool only once the server echoes your `allow` on the event stream. A closed call's confirmation gets no echo.